**"Policy key" and "admin source" in Claude Code managed settings**

A *policy key* is any Claude Code settings key except the two control keys, `wslInheritsWindowsSettings` and `managedSourcesBehavior`. An *admin source* is one of the top three managed sources: remote settings, MDM or OS-level policy (the macOS plist or HKLM registry key), or managed settings files. The HKCU registry is a managed source too, but it is user-writable and therefore isn't an admin source. Both terms describe how Claude Code selects or combines managed sources.